**The `competitive-analysis` command in Claude for Financial Services**

`competitive-analysis` is a slash command in the financial-analysis vertical plugin of Anthropic's GitHub repository anthropics/financial-services, also called Claude for Financial Services. A vertical plugin there bundles skills, slash commands and data connectors for one financial-services vertical. The command's description reads "Create a competitive landscape analysis", and its argument is a company or industry. The file `plugins/vertical-plugins/financial-analysis/commands/competitive-analysis.md` declares both at the top:

```
---
description: Create a competitive landscape analysis
argument-hint: "[company or industry]"
---
```